cloudflared and the proxy together form the tunnel stack of an MCP tunnel on Claude Platform (research preview), and both run inside your network.

- cloudflared comes from Cloudflare and is open source. It opens outbound-only connections to the tunnel edge and carries encrypted traffic from Anthropic to the proxy.
- The proxy comes from Anthropic. It terminates inner TLS, confirms that upstream IPs fall within an allowed range, and routes each request to the right Model Context Protocol (MCP) server by hostname.